A catering company lists three services on its site: weddings, office lunches and private dinners. The owner's nephew suggests marking them 01, 02 and 03 because it looks polished.

The frontend-design skill in anthropics/claude-plugins-official would have Claude check one thing first: whether the content really is a sequence. Many generic designs use numbered markers (01 / 02 / 03), the skill notes, but they are appropriate only for an actual sequence, like a stepped process or a timeline. Three parallel services have no order, so the numbers don't belong. A list of booking steps that customers follow in turn would qualify.

The principle behind this is stated as "Visual structure is information." Outlines, borders, numbering, eyebrows (short labels above headings), dividers and labels should encode useful information about the content rather than decorate it.